**Q: My assumption is that `deleted_at` gets a timestamp for any kind of project in the Claude Compliance API once a user deletes it, the remote-session kind included. True?**

Not for every kind. In the Claude Compliance API's project details, `deleted_at` holds the date-time at which an end user deleted the project, and it is null otherwise. The exception covers the projects you mention. When `is_coordinated` is true, meaning the project's conversations are remote sessions instead of chats, `deleted_at` is always null. For such a project the field never carries a timestamp, so check `is_coordinated` before drawing a conclusion from a null value. Note also whose action the field describes: it records deletion by an end user.